**We're still on an older Claude model that predates adaptive thinking. What's the right way to switch thinking on, and how big can the budget be?**

Older models use an explicit budget. Send `thinking: {type: "enabled", budget_tokens: N}` in the Claude API request, where N is the number of tokens allotted to extended thinking. Two limits apply: N has a minimum of 1024, and it must be less than `max_tokens`. In the Python SDK, these arguments to `client.messages.create()` satisfy both:

```python
max_tokens=16000,
thinking={"type": "enabled", "budget_tokens": 1024},
```

A budget equal to `max_tokens` breaks the second rule. Keep this form to older models; Fable / Mythos 5/5.1/5.2, Opus 4.6+ and Sonnet 4.6+ should use adaptive thinking.